**Who should do the retry, the app or the API?**

The team behind a medical-drama scriptwriting assistant has decided that when a safety classifier on a Claude model declines a request, another model should get a try. In a design meeting they ask where that logic should live.

Claude Platform offers two places. Client-side fallback is a middleware in the Anthropic SDKs, that is, a hook that runs around requests inside your application. It retries a refused request on the fallback models that you list. Server-side fallback moves the work to the Claude API: the API retries the refused request on a fallback model within the same call and returns one response. A team that wants the retry to run in its SDK client against its own list picks client-side fallback. A team that wants to send one call and receive one response picks server-side fallback.